**Owner, Primary Owner and Admin: who manages plugins**

Owner and Primary Owner are the roles that manage a Claude organization's plugins on Team and Enterprise plans. They do so in Organization settings, and their choices cover plugins in claude.ai and Cowork. The role labeled Admin in the members list doesn't include these plugin settings. Enterprise additionally opens them to members whose custom role includes viewing or managing the organization's libraries.